Renée's design agency shares a Slack channel with a client company. She wants Claude to answer questions there, and she wonders whether the access an admin set up on the channel earlier must be redone now that the channel is shared.

The Claude Code 2.1.300 changelog added Slack Connect support to Claude Tag. Slack Connect channels are those shared with another organization. An Owner or a Claude Tag admin can let Claude in Slack answer in them. The option is off by default, so Renée must ask someone in one of those roles to enable it.

Nothing needs redoing on access. Access bundles that an admin attached to a Slack channel keep applying once it becomes a Slack Connect channel, with no need to remove and re-attach them.